**Estimating whether message threads suit your tools**

How long do your async tool calls take? On the Claude Messages API, a call lasting minutes may finish after its short-lived message thread is gone, and delivering the late result then fails with a 404 error. When that would be the usual outcome, threads are the wrong fit. They are also ruled out if a call remains in progress at a `compaction` block. In either situation, omit `thread` from the conversation's requests.